A missing-credentials report from the Anthropic SDK, in a workload meant to use Workload Identity Federation (WIF), means the federation setup is incomplete and no profile is active. One solution is to configure a profile. The other is to provide every environment value the exchange depends on: the rule in `ANTHROPIC_FEDERATION_RULE_ID`, the organization in `ANTHROPIC_ORGANIZATION_ID`, and the JWT through `ANTHROPIC_IDENTITY_TOKEN_FILE` or `ANTHROPIC_IDENTITY_TOKEN`.